**Q: Does Anthropic verify a Google Cloud Storage bucket's key only at activation?**

I believed so, and figured we could change the default key afterward. We run customer-owned storage for Enterprise Frontier Safeguards (beta) on Claude Platform.

**A:** No. The key is compared on every attach. Whenever you attach the bucket to a workspace, Anthropic confirms that its default encryption key matches the one in place when you activated it. The setup file chooses that key, and you shouldn't change it. If the keys differ, the Admin API attach request fails with a 400 error in which `error.details.error_code` is `storage_verification_failed` and `error.details.failed_checks` includes an `encryption` check.